**Why did `/claude-api latency-optimize` stop and quote me a dollar amount instead of just testing?**

*I told it to make my app faster and expected timings right away.*

Showing that a change makes a Claude API application faster takes real requests, and those requests are billed. A request like "make it faster" permits uncommitted edits to your working tree, but spending needs its own yes. The workflow therefore works out the expected cost and asks for approval ahead of the first timed run.

Until you approve, nothing billed runs. Declining doesn't end the work, because it continues on estimates. Naming a budget up front also counts as approval: it covers every run inside that amount and nothing beyond it.